# Briefing: gaps and records in the escalation-flagger skill

**Subject.** The escalation-flagger skill belongs to the commercial-legal plugin in Anthropic's claude-for-legal repository. It relies on the team's practice profile, `~/.claude/plugins/config/claude-for-legal/commercial-legal/CLAUDE.md`, which holds the escalation matrix (who approves what) and the playbook (the team's positions on contract terms). Either can have holes.

**When the matrix names no one.** The skill normally requires a specific person or role from the profile, never a phrase like "escalate to legal leadership." If no entry fits, Claude is to state that the matrix doesn't cover the situation and suggest asking the GC (general counsel) who owns it.

**When the playbook is silent on a term.** Guessing the threshold is ruled out. The skill has Claude ask the reviewing attorney whether that class of issue should escalate, and offer to write the answer into the practice profile so future reviews come out the same way.

**The cost reasoning.** The skill's standing rule is "When in doubt, escalate." By its estimate, an escalation that proves unnecessary takes about 30 seconds of the approver's time and leaves a record that they saw the issue. Missing one means an unapproved term gets signed, and the skill describes that outcome as a one-way door.

**The record.** Recording the escalation is the final step of the workflow. Where the team uses a ticket system or CLM (contract lifecycle management) approval workflows, the escalation is logged there. Where it does not, the review memo receives a note saying that the escalation was sent, who received it and when. The aim is that whoever reads the memo next can see where the issue stands.